`BetaManagedAgentsAgentParams` is a parameter class of the Anthropic PHP SDK that identifies an agent when a Claude Managed Agents session is created. Its `::with()` call takes two values, `id` and `version`, so the session names a specific version of the agent along with the agent itself. The plain alternative, `agent: $agent->id`, supplies the ID alone. The call as written here omits `type:` and needs SDK 1.0.0 or newer.

```php
$session = $client->beta->sessions->create(
    agent: BetaManagedAgentsAgentParams::with(id: $agent->id, version: $agent->version),
    environmentID: $environment->id,
    asyncTools: ['type' => 'enabled'],
    title: 'Versioned run',
);
```